**If I forget `awsRegion` in the TypeScript Bedrock client for Claude, it'll throw and tell me, right?**

No, it picks a region for you. The `AnthropicBedrock` client from `@anthropic-ai/bedrock-sdk` first reads the `AWS_REGION` environment variable, and when that isn't present it defaults to `us-east-1`. Your requests to Amazon Bedrock then go to `us-east-1`, whether or not you intended that.

The error you expect belongs to the Python `AnthropicBedrock` client, which also consults `~/.aws/config` and raises `ValueError` when no region resolves. The TypeScript SDK does not read `~/.aws/config` for the region. Set `AWS_REGION`, or state the region in code:

```typescript
import AnthropicBedrock from "@anthropic-ai/bedrock-sdk";

const client = new AnthropicBedrock({ awsRegion: "us-west-2" });
```